Server-side fallback on Claude Platform lists ten supported models. The feature is in beta (header `server-side-fallback-2026-07-01`) and has the Claude API rerun a refused request on a different model. The supported model IDs are:

- `claude-fable-5-2`
- `claude-mythos-5-2`
- `claude-fable-5-1`
- `claude-mythos-5-1`
- `claude-fable-5`
- `claude-opus-5-6`
- `claude-opus-5-5`
- `claude-opus-5`
- `claude-sonnet-5-6`
- `claude-sonnet-5-5`